Fantasy authors paste whole series into a continuity checker built on Claude Opus 4.6, and a 650,000-word saga has always been accepted by its word-count gate. The developer assumes any model with a 1M-token context window will take the same saga.

The assumption fails because of the tokenizer, which determines how text is divided into tokens. Models before Claude Opus 4.7, Claude Opus 4.6 included, fit about 750k words in 1M tokens. The current tokenizer, introduced with Claude Opus 4.7, fits roughly 555k words, or 2.5M Unicode characters, in the same 1M tokens.

By those estimates, 650,000 words sits under the Claude Opus 4.6 figure but over the current-tokenizer figure, so the gate needs a per-model threshold. For smaller spans, 200k tokens is roughly 150k words. All of these figures are approximate.